**`roles/claude.user` for self-hosted workers**

`roles/claude.user` is the role to grant, on the project, to the Google Cloud identity of a self-hosted worker for Claude Managed Agents (beta) on Claude Models on Google Cloud (Anthropic managed). It contains every permission that a worker needs. The worker is the process you write to claim sessions and run the agent's tool calls, and its credentials must stay where those tool calls can't reach them.